**RPM, ITPM and OTPM in the Claude API**

RPM, ITPM and OTPM are the three key metrics in which Claude API rate limits are currently measured:

1. RPM stands for requests per minute.
2. ITPM stands for input tokens per minute.
3. OTPM stands for output tokens per minute.

The values for these metrics depend on the organization's usage tier. Exceeding any one of them produces a 429 error that says which limit was exceeded.